`input_schema`, the JSON Schema for a Claude API tool's inputs, comes with three recommended practices. Each property gets its own description. A parameter with a fixed set of values uses `enum`. The `required` list holds only the parameters that are truly required, and the rest are optional with defaults.

```json
{
  "type": "object",
  "properties": {
    "query": {"type": "string", "description": "Text to search for"},
    "sort": {"type": "string", "enum": ["newest", "oldest"], "description": "Result order"}
  },
  "required": ["query"]
}
```

Here `sort` is optional and accepts only two values.